**Q: Our admin says Cowork is being turned off next week now that we have the unified Claude experience. I have some old tasks that ran on my computer. How do I save them, and can I load them back in later?**

Before Cowork is turned off in your Enterprise organization, open each earlier Cowork task that ran on your computer and that you want to keep, and type:

```
/export
```

This saves that task's transcript as a zip file. Repeat it for every task you care about. The zip file is for reference only and can't be reopened as a task. Once Cowork is off for your role or your organization, those tasks open read-only, and scheduled tasks on your computer stop.